Preventing Claude Code from reloading settings or skills after a file edit takes either exit code 2 or the top-level JSON output `"decision": "block"`. With no `decision` field, the reload goes ahead. These controls belong to the `ConfigChange` hook, which fires when a configuration file changes mid-session, and they have no effect on the `policy_settings` source (`managed-settings.json` or files in `managed-settings.d/`). Skipping a reload isn't the same as getting rid of the edit: that requires reverting the settings change on disk and restarting every session that is running.